A bookkeeper saved October's Claude spend on November 2. When she reran the same report two days later, the numbers had shifted slightly.

Revisions like this are normal for the Claude API's Get Cost By Dimension endpoint (`GET /v1/organizations/analytics/cost`, in beta, header `anthropic-beta: analytics-usage-cost-2026-08-24`). Values can change as late events arrive and reconciliation runs, until about 7 days after the end of the calendar month the usage falls in. Values for October 1 can change until about November 7, so she should close the month after that.

The response's `data_refreshed_at` gives the timestamp of the export it was served from. Data is typically refreshed every 4 hours, and anything beyond that timestamp is incomplete; setting `ending_at` to that value or earlier gives stable results. When no export yet covers any part of the range, `data_refreshed_at` is null and `data` is empty.